**Q: We're thinking about running Claude through a cloud platform. Can I count on web search working the same wherever we deploy?**

Don't assume so, because not every cloud platform offers Claude's web search tool. This is the Messages API tool that lets Claude search the web while working on a request, added through an entry named `web_search` in the `tools` list. It's a server tool that runs on Anthropic's infrastructure, with no handler in your own code.

If your application relies on Claude looking up facts that are newer than its training, confirm that the specific platform you're considering offers web search before you commit to it.